Don't create a token or start an upgrade yet if a Claude Enterprise MCP tunnel runs an alpha build of the chart. Contact the Anthropic account team for the steps first, because the values and image names in those builds differ. The upgrade can cut long calls, although the tunnel holds on to its ID, its domain, and its connectors. This path applies to any `3.0.0-alpha` release.